Clicking a song title in a band's rehearsal app should open the arrangement note that the agent saved for that song. The developer already has the note's ID and wonders whether the request needs an extra flag before the text comes back.

No flag is needed. Claude Managed Agents memory stores (beta) hold text documents called memories, and GetMemory reads one of them by its `mem_...` ID:

```
GET /v1/memory_stores/{memory_store_id}/memories/{memory_id}
anthropic-beta: agent-memory-2026-07-22
```

The `view` setting, either `"basic"` or `"full"`, governs whether `content` is populated, and this endpoint defaults to `view="full"`. The same default applies to the `retrieve` method in the Python and TypeScript SDKs, which also add the beta header automatically. The rehearsal app can make the plain request and display the returned `content` directly.